Twelve agents at an auto-parts distributor read manufacturer catalogs on Claude Managed Agents. Whenever an unreliable knockoff site turns up, a developer pastes its domain into twelve separate `blocked_domains` lists.

One organization-wide list can do that job. From October 20, 2026, admins who kept web fetch on could set allowed or blocked domains for web fetch on the **Capabilities** page of the Claude Console (platform.claude.com/settings/capabilities). The Managed Agents `web_fetch` tool began following those restrictions in the same release.

The organization's list adds to each agent's own list and does not replace it. A URL must pass both the organization's list and the `allowed_domains` or `blocked_domains` list on the agent's `web_fetch` tool. URLs reached by a redirect face the same two checks, so a catalog link that forwards to a blocked domain does not get through.